**Q: How strict is the layout of a Claude API cost-optimization report? I'd like to lead with the diffs, since that's what reviewers care about.**

The order is fixed, so the diffs come fourth. The report has six sections:

1. Starting assumptions: scope, quality bar, baseline, platform, and pages fetched with dates
2. Token profile
3. Ranked shortlist
4. Proposed changes
5. Levers skipped, and why
6. Next step or approvals needed

The other fixed element is the set of columns in the shortlist table: `Lever`, `Type`, `Savings ceiling` and `Data source`. Beyond the section order and those required columns, the format of a Claude API cost-optimization report is flexible, so you can shape the content inside each section to suit your reviewers.